**Does a Claude organization webhook endpoint get every event by default, with filtering left to me?**

You do the choosing up front. An endpoint receives the event types named in its `enabled_events`, which you set when creating or updating it through the Admin API. Organization webhooks are in beta on the Claude API (header `webhooks-2026-10-07`).

Two groups you can subscribe to cover your infrastructure:

- **Encryption key events** tell you that your key management service (KMS) keeps refusing one of your customer-managed encryption keys, or that the key works again. The types are `external_key.failed` and `external_key.recovered`.
- **Customer-owned storage events** tell you that one of your buckets failed Anthropic's daily check, or passed it again.

User profile events can also be listed, but Anthropic doesn't send them because their delivery isn't live.